A land-surveying firm's only developer needs the exact lines to type. The certificate he made by hand for the VM connecting a parcel-records MCP server to Claude is nearly out of days, and he has just opened a new terminal.

His setup is an MCP tunnel on Claude Platform (research preview), deployed with Docker Compose without programmatic access. Renewal there takes two `openssl` commands, run inside `mcp-tunnel/`. Because the shell is fresh, `TUNNEL_DOMAIN` must be exported first:

```bash
export TUNNEL_DOMAIN=YOUR_TUNNEL_DOMAIN_HERE
openssl req -new -key data/tls.key -out /tmp/server.csr \
  -subj "/CN=${TUNNEL_DOMAIN}"
openssl x509 -req -in /tmp/server.csr \
  -CA data/ca.crt -CAkey data/ca.key -CAcreateserial \
  -out data/tls.crt -days 90 \
  -extfile data/tls.ext
```

The first command builds a certificate signing request from the existing key. The second signs it with the existing CA, producing a 90-day certificate at `data/tls.crt`.